Spend limits in the Claude Console (`platform.claude.com/spending/spend-limits`) is where an organization sets its own ceiling on Claude API costs. The procedure has three steps:

1. Open the Spend limits page.
2. Beside the organization's **Monthly spend limit**, click **Adjust limit** or **Set limit**.
3. Enter a new value.

The value cannot exceed the monthly spend cap of the organization's current usage tier.